**I thought Claude Code prompts wait forever. I left an auto mode session running, and a delete prompt had been denied by the time I came back. What happened?**

Its countdown expired. In Claude Code v2.1.281 and later, when a session is in `auto` or `bypassPermissions` mode, the terminal's permission prompt for a critical-path removal (an `rm` on a target Claude Code treats as critical, like `~`) can show a two-minute timer. If nobody answers in time, Claude Code denies the command and tells Claude what to do instead, which lets an unattended session carry on working.

When you are at the keyboard and need longer to read the command, press any key while the prompt is open. That halts the countdown, and the prompt stays until you answer.